Samsara MCP, a plugin in the Claude marketplace that connects Claude to a Samsara account, provides five tools. Its listing names them as follows:

- `describe_query`
- `read_reference_card`
- `report_agent_experience`
- `run_query`
- `samsara_assistant`

The listing says that Claude uses Samsara's tools to find the queries available for an account, run them against live data, and work through multi-step tasks.